# Lasting approvals for write tools in the local Microsoft 365 connector

The local Microsoft 365 connector in Claude Desktop has write tools, which change data in Microsoft 365. From Claude Desktop 20.12914.0 on, a user who is asked to approve a write tool can give an approval that covers more than the current call. Eleven tools are excluded: `outlook_delete_event`, `outlook_respond_to_event`, `outlook_set_vacation`, and the eight send tools, which send mail, create or update calendar events, and post Teams messages.

How far an approval reaches depends on where Claude calls the tool.

In a task or a chat, the prompt has two lasting choices. **Allow for this task** holds until the task ends. **Allow for all tasks** extends to later tasks, and it also reaches the runs of scheduled tasks in the Claude tab unless the administrator sets `mcpScheduledTaskApprovalLifetimeDays`.

In a Code session, the choice is **Always allow**. It writes an allow rule for the tool into the user's Claude Code settings, which is why it applies in every project. An SSH host or WSL narrows the approval to that one session. With Claude Desktop 20.24353.0 or later, **Always allow** on an SSH host can also extend to later sessions on the same host.

A lasting approval removes the person from later calls. Text that Claude reads, an incoming email for instance, can lead Claude to use the approved tool again while nobody is asked. The eligible tools include those that delete mail and files, create mail filters, and make sharing links. Disconnecting the connector does not clear the approval, and neither does signing in with another account.